**Which special memory tool do I enable so my Claude Managed Agent can save and recall things from its memory store? I can't find one.**

You can't find one because Managed Agents memory stores (public beta) have no dedicated memory tools. A memory store is a collection of text documents that persists across sessions, and the agent sees it as a directory. Each store attached to a session appears in the container at `/mnt/memory/<store-name>/`, which is a FUSE mount on cloud sandboxes. The agent works on that directory with the standard file tools: `bash`, `read`, `write`, `edit`, `glob` and `grep`. Recalling something means finding and reading a file there. Saving something means writing or editing a file, which requires the store to be attached with `"read_write"` access, the default.